Chats, files, and projects are kept indefinitely by default, and that changes when the organization configures different retention rules or a user deletes the content earlier. None of these content rules set the lifetime of event records in Anthropic's Compliance API. The log of who created a chat or uploaded a file runs on its own 6-year clock. That log is the Activity Feed, and its retention is independent of the organization's content retention policy.